# Handover memo: what Claude Code connects to, and the key for each route

Welcome to the admin rotation. Claude Code reaches outside resources in several ways, and each has separate keys in managed settings, the organization policy that takes precedence over developer configuration.

Start with sandboxing, which isolates the filesystem and network at the OS level and uses domain allowlists. The keys to know are `sandbox.enabled` and `sandbox.network.allowedDomains`. Bash sandboxing can limit the hosts that commands such as `curl` reach, but it isn't a security boundary.

Hooks come next. `allowedHttpHookUrls` restricts HTTP hook URLs, and `allowManagedHooksOnly` restricts which hooks run.

MCP (Model Context Protocol) servers have five controls: `allowedMcpServers`, `deniedMcpServers`, `allowManagedMcpServersOnly`, `managedMcpServers`, and a deployed `managed-mcp.json` file. They support three approaches: limiting the servers users can add or connect to, deploying a fixed set, or supplying remote servers to all users next to the ones they run themselves.

Plugin marketplaces are the last route. `strictKnownMarketplaces` and `blockedMarketplaces` govern which marketplace sources users may add and install from. `disableCommandPluginSources` blocks plugin sources of the `command` type. `pluginSuggestionMarketplaces` is an allowlist of marketplaces whose plugins may be suggested in the terminal.

One key in the marketplace group touches more than plugins. Some CLI flags sideload plugins, agents, and MCP servers for a single run, and `disableSideloadFlags` makes Claude Code reject them, so review it whenever you change the MCP server policy.